**Rerunning a registration script**

Running a setup script again with the same Amazon S3 bucket details doesn't produce a second record, because Anthropic refuses a repeat registration of a bucket. The same refusal meets an admin whose colleague registered the bucket earlier for Enterprise Frontier Safeguards (EFS, beta) customer-owned storage. The existing External Storage, whose `estrg_` ID later steps need, can be found by listing the records with this Admin API request:

```
GET /v1/organizations/external_storage
```